**`compaction` blocks, running calls and threads**

A `compaction` block appears in a Claude Messages API conversation that uses compaction at a token threshold. With async tools, a tool call can still be running at the point where that block occurs. In that case, send the conversation without `thread`, the parameter that puts a conversation on a message thread. The rule is tied to a call that is unfinished at the block.